**Q: Our approved supplier table has a couple of finishing categories that overlap a bit, honestly. When I ask Claude for Manufacturing to source a part, how will I know which category it used?**

The `supplier-quote-request` skill tells Claude to state which row of the `### Approved suppliers` table it matched and why. That table lists approved suppliers by commodity, so Claude first finds the commodity that the part or process belongs to and then shows its reasoning. The skill's own example cites a drawing note: "black oxide, matched on the drawing note 'black oxide per MIL-DTL-13924'".

For overlapping categories like yours, the instruction is to stop and ask. Where two rows could match, Claude is told to ask the buyer which one applies and not to pick one itself.